`agent_identity.key_file`, `agent_identity.key_secret`, and `agent_identity.kms_key.key` expect different kinds of values on a self-hosted Claude Managed Agents server. `key_file` takes the path of the PEM private key that signs agent tokens. `key_secret` takes the name of the secret holding that key in your secret manager, written without `secret_store.prefix`. `kms_key.key` accompanies `kms_key.provider` and takes the key's ARN for `aws_kms` or the resource name of one key version for `gcp_kms`. Configure only one of the three options.